An audiobook publisher's Go service, which writes back-cover summaries, has stayed on an older Claude model for one reason: it was the newest name the team could find among the library's predefined values. That reasoning does not hold for the Claude API Go SDK.

The SDK's typed `anthropic.ModelClaude*` constants trail behind model launches, and a particular release may include constants only for previous-generation models. Their presence reflects what that release happened to ship, so a model should not be chosen because it has one.

A plain string id has no such limit. It works for every Claude model on every version of the SDK, because `anthropic.Model` is an alias for `string`. The team can move to Claude Opus 5.6, the recommended default, by writing its id in `anthropic.MessageNewParams`:

```go
Model: "claude-opus-5-6",
```

The id is accepted whether or not the installed release has a matching constant.